**Q: I want a finished Claude project out of my sidebar. Archiving only hides it, and the threads keep watching their PRs, correct?**

Archiving does more than hide it. **Archive**, in the project's sidebar menu, hides the project from the sidebar and also archives its cloud threads. That stops any cloud thread that was running or watching a pull request. The project's scheduled tasks don't run while it's archived either.

A thread running on your own computer is different: it keeps running after you archive. To stop it, click the laptop icon in the thread's header and select **Disconnect**. This applies to Projects, in public beta on Pro, Max, Ultra, Team, and Enterprise plans.